`time-entry` is a skill in Referent, a Claude marketplace plugin for law firms. It does two things: it captures billable time into Referent, and it writes client-ready narratives, the written descriptions of that work. The skill's description says to use it when the user wants to log time, bill hours, record what they worked on, or reconstruct a timesheet from the day's work.